A prompt cache that continues to match, and later thinking blocks that remain valid on models with preserved thinking, both result from one habit in a Claude Messages API tool loop: the application does not alter messages it has already sent. A recurring reminder can follow that habit at no token cost, because a spent copy renders nothing and can simply stay where it was. Reminders that work this way are turn-scoped system messages, marked with `clear_at: "next_user_message"`. They are in beta and require the `mid-conversation-system-clear-at-2026-08-21` header.